A startup founder is preparing for a board meeting. The directors will ask what each new customer costs to win, how long that money takes to come back, and how much business is on the way.

The pipeline table in the `performance-report` skill, part of Anthropic's marketing plugin in the knowledge-work-plugins repository, defines four relevant metrics. Customer acquisition cost (CAC) is total marketing plus sales cost divided by new customers, so sales spending counts too. If the company spent $60,000 across both and won 30 customers, CAC is $2,000. CAC payback period is the number of months needed to recover CAC from revenue, and it indicates unit economics health.

For upcoming business, pipeline generated is the dollar value of opportunities created, and pipeline velocity is how fast deals move through the pipeline.